The Dragonboat plugin for Claude exposes six tools whose names begin with `create_`. Going by those names, they cover capabilities, customer requests, entity comments, objectives, portfolio items and solution requests. The Claude marketplace listing for Dragonboat spells the six create tools as follows:

```
create_capability
create_customer_request
create_entity_comment
create_objective
create_portfolio_item
create_solution_request
```